**What the Skill Integration example documents about its skill**

The "Skill Integration" example, `commands/document-api.md` in the plugin-dev plugin's command-development skill (anthropics/claude-plugins-official), does more than name the api-documentation-standards skill. Its prompt also spells out what that skill supplies:

```markdown
The skill provides:
- Standard documentation templates
- API documentation best practices
- Common patterns for this codebase
- Quality validation criteria
```

Four key features are listed for this Claude Code plugin command: it invokes the plugin skill by name, documents the skill's purpose, sets clear expectations and leverages the skill's knowledge.